Yusuf keeps a Markdown shortcut for drafting standup notes in his home folder, and his repository holds another for running a release. Before launching a Python agent with the Claude Agent SDK, he was about to copy the home-folder file into the repository so the agent could see it.

No copy is needed. Both are custom command files, flat Markdown files whose names become `/<name>` commands. The SDK reads them from `.claude/commands/` for the project and from `~/.claude/commands/` for the person. Those are the same two scopes it uses for skills, which live in `.claude/skills/` and `~/.claude/skills/`.

To confirm that both loaded, Yusuf prints the session's command list from the `init` system message:

```python
if isinstance(message, SystemMessage) and message.subtype == "init":
    print(message.data["slash_commands"])
```